**Q: Custom indicators in TextToQuant have to be Pine Script, correct?**

No, Pine Script is one of three choices. The TextToQuant plugin in the Claude marketplace lets you author custom indicators in Pine Script, JavaScript or Python. Once written, an indicator can be used in your strategies, which the plugin backtests on real market data. Pine Script does appear on its own in a different feature: the listing names it as the format for exporting a strategy. For writing indicators, all three languages are listed.